**Guru for Claude: an overview**

Guru is listed in the Claude marketplace at claude.com/marketplace/plugins/guru. The listing sums up its purpose in one line, "Search and interact with your company knowledge", and offers an "Add to Claude" option.

The integration works through Guru's MCP Server, which links Anthropic's Claude to the knowledge a company keeps in Guru. Guru calls that knowledge the company's "trusted knowledge layer." According to Guru's listing, the connection means every AI answer is grounded in information that is verified and permission-aware, and not in outdated documents or hallucinations.

A second claim in the listing concerns shared context. Guru says its server links Claude to the same governed context that a company's teams use. It presents three qualities of Claude's responses as the result: they are consistent, they are cited, and they are explainable.

These statements are Guru's own description of its product. They set out what Guru says the server does for Claude's answers, namely drawing on verified company information that respects permissions and drawing on the same context as the company's people.